# Self-test: session volumes in self-hosted Claude Managed Agents on Kubernetes

The dispatcher is the component that assigns each session a sandbox pod and deletes volumes. `dispatcher.retentionDays` is its idle-cleanup setting in `cma-values.yaml`.

**1. A sandbox pod disappeared overnight. Are the agent's files lost?**
No. `/workspace` is a per-session volume, sized 10 GiB by the chart's defaults, and it outlives the pod so that the following message finds the files.

**2. `retentionDays` was never set. When do unarchived idle sessions get cleaned up?**
They don't, because the default of `0` disables that cleanup.

**3. A sandbox has been stopped for 40 days, and today the value becomes 30. How long is its volume safe?**
Possibly only about 5 minutes. Earlier stopped days count toward the limit.

**4. Sessions wait up to 10 days for a message, and the longest outage is 3 days. Is 12 enough?**
No, the value should exceed 13. Otherwise a returning session could start in a sandbox that has none of its `/workspace` files, only new clones of its repositories.

**5. One session's files must be removed. Does lowering the value guarantee it?**
It does not, as the dispatcher can keep a volume longer. Archive the session once its turn ends, and the volume is usually deleted within about 5 minutes.

**6. A deleted session is absent from the dispatcher's log, which reports such sessions every 5 minutes, even after a retry 5 minutes later. How do you check its volume?**

```bash
kubectl -n cma get sandboxes -l anthropic.com/session-id=<session-id>
```

No output means no volume. A listed sandbox means that you confirm the session is deleted before removing anything. Outside GKE, replace `sandboxes` with `sandboxclaims`.